Choosing a rollback target for a Claude Enterprise plugin starts with seeing its earlier versions. The Plugins API presents them in reverse chronological order: item one matches `latest_version_id`, and older versions follow by descending `created_at`. A request can set `limit` as low as 1 or as high as 1,000, and the `read:plugins` scope on an Enterprise Admin API key is sufficient. The request to send is `GET /v1/organizations/plugins/{plugin_id}/versions`.